**Q: I'm new to the Zoom Video SDK on Windows and the API looks huge. Is there an overall structure I can learn first?**

Yes. The partner-built Zoom plugin in the GitHub repository anthropics/knowledge-work-plugins includes a Windows concept guide, "SDK Architecture Pattern", which says every Zoom Video SDK feature follows one universal three-step pattern:

1. Get a singleton: the SDK, a helper, the session or a user.
2. Implement the delegate, `IZoomVideoSDKDelegate`, whose callbacks receive events.
3. Subscribe and use: call methods and receive events.

The guide describes the architecture as "perfectly consistent" and says that once you understand this pattern, "you can implement ANY feature." For audio, for instance, you fetch the audio helper, call its methods, and handle audio events in the delegate.